**Questions and answers: measuring Claude Code adoption with the Claude Enterprise Analytics API**

An engineering lead at a Claude Enterprise organization is planning an adoption dashboard fed by the Claude Enterprise Analytics API. These are the coverage questions to settle first.

*One team runs Claude Code through Amazon Bedrock. Will its work show up?*

No. Claude Code activity from Bedrock usage is outside what this API returns, so the dashboard should state that the team's Bedrock work is excluded.

*Can commits and lines of code serve as the headline metric?*

That depends on whether the organization uses customer-managed encryption keys. If it does, Anthropic withholds certain Claude Code and Cowork details from usage analytics as a data protection. In user activity, `commit_count` and `lines_of_code` under `claude_code_metrics.core_metrics` may read zero, and `pull_request_count` may fall short of the pull requests really made. Such an organization should not measure Claude Code use with them.

*Would skill counts work as a substitute in that case?*

They have a gap as well. With customer-managed encryption keys, a user typing `/skill-name` in Claude Code or Cowork adds nothing to skill usage or to Cowork skill counts in user activity. The count keeps skills that Claude invokes with no slash command.

*The dashboard also shows spend for each person. Why might today's figures be short?*

Some usage and cost from the past few hours has neither product nor user yet. Reports grouped by `product` show it as `product: null`, while `user_cost_report` and `user_usage_report` skip it. A subsequent data refresh attaches the product and, where there is one, the user.